Keeping a long MCP call's result on Claude Platform on AWS takes two steps in Claude Managed Agents (beta, async tools). Send a `user.message` before 6 hours pass since the last user event, and run the call on the primary thread, because the message has no such effect on a subagent's thread. Otherwise the session can go idle with an error while the MCP Task is unfinished, leaving the script without its result. The cause is the session's reauthentication requirement.